**Q: I'm new to the User Profiles API on the Claude platform. How does a profile show whether it stands for a person using my app or a company I resell model access to?**

That distinction is carried by `UserProfileAccessType`, which describes how the platform uses the API on behalf of the entity a profile represents. It has two values:

- `"application"`: the platform sells a product that uses the API behind the scenes, and the profile represents an individual end-user of that product.
- `"passthrough"`: the platform resells raw inference, and the profile identifies the resold-to company.

A person using your app therefore matches `application`, and a company that buys raw inference from you matches `passthrough`.